**Q: Does the TechWolf Content Studio plugin ship with eight skills? That's the number I remember.**

Yes, eight is correct. The Content Studio listing on the Claude plugin marketplace names these skills:

- `analyze-performance`
- `brainstorm-linkedin`
- `brainstorm-opinion`
- `content-studio`
- `setup-content-studio`
- `write-blog-post`
- `write-linkedin-post`
- `write-opinion`

They can be sorted by job. Three are for writing, with one each for blog posts, LinkedIn posts and opinion pieces. Two generate ideas: `brainstorm-linkedin` and `brainstorm-opinion`. One, `analyze-performance`, studies engagement across published posts. The last two get a user started, since `content-studio` is the plugin's entry point and `setup-content-studio` creates a new content studio for a person.